**I want to halt a Claude Managed Agents session, and I was going to send it a message saying "stop." Will that work on Anthropic-managed Claude in Google Cloud?**

Use an interrupt event for that. On Claude Models on Google Cloud (Anthropic managed), the procedure for stopping a running session has three steps:

1. Send the session a `user.interrupt` event, and don't send a `user.message` event after it.
2. Wait until the session's status is `idle`.
3. Archive or delete the session if you no longer need it.

The last step is optional and comes after the session reaches `idle`. Revoking Google Cloud access from the identity that created the session isn't a substitute, since access is checked when the session is created and not while it runs.